Four test jobs run every night for a beekeeping assistant that remembers each hive's inspection history between chats, one job for each platform that the product ships on. Ines wants a single lookup that gives each job the right opt-in value.

The assistant's recall comes from Claude Managed Agents memory stores, a beta feature that carries information across sessions. The beta header for a memory store request is chosen by platform:

| Platform | Beta header |
| --- | --- |
| Claude API | `agent-memory-2026-07-22` |
| Claude Platform on AWS | `agent-memory-2026-07-22` |
| Claude Models on Google Cloud (Anthropic managed) | `agent-memory-2026-07-22` |
| Amazon Bedrock | `managed-agents-2026-04-01` |

Each job sends one value. The first three platforms return a 400 error when both headers arrive on a memory store call, and `agent-memory-2026-07-22` shouldn't be sent to Amazon Bedrock.